Use structured outputs on Claude Platform for four kinds of work: extracting data from text or images, sorting content into categories, generating structured reports and formatting API responses. The feature makes Claude's responses follow a schema so that code can parse them. It is also the remedy when careful prompting has not been enough and responses still contain invalid JSON, missing fields, inconsistent types or other schema violations.